To keep the monthly key inventory short, a developer at a bike-share company plans to reuse one encryption key everywhere. The station-report generator's Claude data will land in the company's own bucket, and the key already protecting that bucket looks like a handy one to give Anthropic too.

Claude Platform calls for two separate keys when a workspace combines customer-owned storage with a customer-managed key, and the same key must not serve both jobs.

* The bucket's key is created along with the bucket and its roles. It encrypts the bucket.
* The customer-managed key is created in the company's key management service (AWS KMS, Google Cloud KMS or Azure Key Vault). It encrypts the data, and it is the one attached to the workspace.

The developer should create a new key for the workspace, noting that attaching it is permanent.